A production planner's factory counts some goods by the piece and others by the box, and she asks why the dashboard will not give her one output total. The explanation is in the pulse day record contract of the claude-for-manufacturing plugin, from Anthropic's claude-plugins-official repository. This record, a row per site per production day, stores `planned_qty` and `actual_qty` (good output) as objects that map each unit to a number:

```yaml
planned_qty: { each: 1530, box12: 520 }
actual_qty: { each: 1502, box12: 509 }
```

When either field carries two units, such as `each` and `box12` here, the reader plots two series, or one per unit. It never sums them, and the field definition likewise says quantities are "Never summed across units." The planner compares 1502 with 1530 for `each`, and 509 with 520 for `box12`.